"Design space," as the design-space-explore skill in the Claude for Manufacturing plugin defines it, means the range of possible designs for a part. Two sets of bounds shape it. One is what the engineers are allowed to vary: wall thickness, rib count, hole pattern and material. The other is what the part must satisfy: envelope, mass, load, cost and manufacturability. The skill notes that a team designing a part rarely has one answer and has this range instead.